**What `tool_changes` records and which header enables it**

`tool_changes` holds the tool changes made by mid-conversation system messages (`role: "system"` entries in `messages`) that a Claude API compaction summarized. The compaction block records this field when the compaction request carries the `inline-tools-2026-09-15` beta header. Sending the header once is not enough: it belongs on every request that includes the block. Compaction with preserved thinking is itself in beta under `compact-2026-09-04`, on models such as `claude-mythos-5-2` and `claude-sonnet-5-6`.